A team whose eval for a Claude-powered app already writes results to its own folder does not have to reorganize before hill-climbing, the loop of editing the codebase and rescoring. Their arrangement stays, on one condition: for each case, a run yields a grade dict, `usage`, `model` and a complete transcript, all tied to a single model call. Teams with no earlier results directory begin from the default tree at `.claude/hillclimb/<flow>/`.